When a class consists of beginners who need structure and who build skills best one after another, an educator can teach the AI Fluency Framework in a fixed sequence. Delegation comes first, Description second, Discernment third and Diligence last. Claude Academy's course on teaching AI Fluency calls this step-by-step progression the linear approach and identifies it as the best fit for such students.